**Slightly nervous question: if a script changes our Claude Desktop setup through the Admin API, how does it reach users, and does anyone get told?**

Users' apps pick up a change written through the Admin API the same way they pick up one saved in the Enterprise Admin Console. As for notification, Owners receive an email alert when a write changes any of these:

- where users' apps connect or sign in
- what can run on users' devices
- the configuration's `status` (`active` or `disabled`)

The alert identifies the Admin API key that made the write by its ID, which has the form `apikey_…`, so Owners can tell which key was used.